Since installing an add-on, Wen has noticed that the check in his project's settings file, which used to run ahead of each shell command, stays silent.

The order in Claude Code explains it. `PreToolUse` hooks from every settings file except managed settings, and from plugins' `hooks/hooks.json`, run after the last mod calls `next`, as part of Claude Code's own behavior. A mod that answers `tool.call` without calling `next`, such as one returning `{ deny: '...' }` for Bash, keeps them from running.

A mod that does call `next` lets them run and sees their decision in the result:

```javascript
on('tool.call', async ($, e, next) => {
  const result = await next(e)
  $.ui.log(e.tool + ' finished')
  return result
})
```

Wen should look for an installed mod that returns early on Bash calls. `PreToolUse` hooks from managed settings differ: they run before any mod's `tool.call` hook.